PopHIVE Public Health Data is a plugin in the Claude marketplace that gives access to near real-time public health data drawn from PopHIVE dashboards. Its listing names six subject areas: immunizations, respiratory diseases, chronic conditions, hospital capacity, injury/overdose rates and youth mental health trends. The plugin's marketplace page carries an "Add to Claude" link.